**Which ID goes where when deleting a memory on Amazon Bedrock**

An ID that begins with `memstore_` identifies a memory store, while one that begins with `mem_` followed by its own characters identifies an individual memory. Deleting a memory through the Claude API on Amazon Bedrock takes one of each, supplied as strings in the URL `/anthropic/v1/memory_stores/{memory_store_id}/memories/{memory_id}`. The `memstore_...` value of the containing store fills `memory_store_id`, and the `mem_...` value of the memory being removed fills `memory_id`. Those are the path parameters of the beta Delete a Memory endpoint.